**A 400 error on compaction although nothing is running**

All background jobs are done, yet a request to compact the conversation is rejected with a 400 error. On the Claude Messages API, what matters is the history and not the current state: a running or late result from async tools anywhere in `messages` rules out compaction on demand. The field that triggers the rejection is `compaction`. For such a conversation, let compaction happen at a token threshold, which async tools do support, through the `compact_20260112` edit.